# Reference: Claude Cowork and its projects by plan

Claude Cowork runs on desktop on every paid plan, while other surfaces and project features vary. Projects are workspaces that group related Cowork tasks. The new Claude experience combines chat and Cowork, and you have it if the message box no longer shows "Chat" and "Cowork" options.

| Capability | Pro, Max, Ultra | Team | Enterprise |
|---|---|---|---|
| Cowork on desktop | Available | Available | Available |
| Cowork on web and mobile | Available | Available, in beta | When an owner enables it |
| New Claude experience | Available | Where Chat and Cowork unified is turned on | Where Chat and Cowork unified is turned on |
| Automatic move of folder-based projects to the Claude account | Happens in Claude Desktop | Once Chat and Cowork unified is on for the user | Once Chat and Cowork unified is on for the user |

**The automatic move.** Claude Desktop takes projects that were created from a folder on the computer and moves them into the user's Claude account. Names are preserved, and the original local project drops out of the projects list.

**Sharing.** Project sharing is a Team and Enterprise feature and works as it does for projects in Claude. People in the organization can receive "Can view" or "Can edit" access, which can be changed or removed later. Group sharing is in beta for Enterprise plans.

**Project versions.** Two versions of projects exist, and they have different limits. Classic projects aren't available in Claude Code. The new version of projects (beta) works in Claude Code where it's turned on, but projects on that version can't be shared.